**Preflight checklist: before launching combination passes on a Claude API workload**

In a measured latency search, a *configuration* is one setting of model, effort and thinking, and a *combination* is a set of other changes switched on together. Work through these checks before spending eval budget on combinations.

- [ ] **The list holds three kinds of combination.** One has every change off. One has every kept change on that costs neither quality nor money. The rest take that second set and add a single extra: one trade (a kept change that costs quality or money) or one "can't tell" change still in play.
- [ ] **The grid is complete.** Each combination is scheduled on each configuration carried forward from the sweep, and all results land in one table.
- [ ] **No combination contains changes that can't run together.** A message thread, which stops re-sending the conversation, excludes some other latency changes. The thread goes in one combination and the changes it excludes go in an alternative one.
- [ ] **Per-message effort has been reset for each configuration.** It uses only the effort levels that the configuration accepts and is not copied over from another model.
- [ ] **Changes sized from logs are left uncrossed.** They do not multiply the table.
- [ ] **Seconds-only changes have an eval appointment.** A change timed on one request or sized from logs has no quality evidence yet. It meets the eval once, either in a combination or in the later passes that remove each kept change once, where changes left out of the combinations are also added once.